**Questions and answers: what Claude Code checks on its own, and what is left to you**

These answers follow Delba de Oliveira's article on verification loops in Claude Code, dated July 22, 2026.

**Where does verification fit in a coding session?**
Most agentic coding sessions, the article says, run as a loop. After you ask for a change, Claude gathers context, takes action and verifies the results, returning for additional context if needed. Verification is how an agent checks its work before responding.

**Which signals does Claude already use?**
It observes deterministic signals in the codebase, including type checkers, linters, tests and runtime errors. Claude also aims to catch and act on error codes and warnings from any tool you provide, such as a linter. Listing your exact build and test commands in CLAUDE.md is good practice, because Claude then doesn't have to infer them.

**Are there skills for verification?**
The built-in `/verify` skill builds, runs and observes the changes in your application. Spec validation is another approach: a skill that helps verify each change against a markdown spec in the repo and looks to fix violations.

**What remains manual?**
Whatever Claude can't infer becomes steps you take by hand. Those steps can be transformed into verification loops, in which Claude checks the work and attempts to fix it.

**When is a custom loop worth writing?**
Write one when you keep making the same small corrections every time Claude implements a new feature, and begin by noting everything you do each time. On a new project, describe the best-practices version in plain English, as you would for a new teammate on day one.